`POST /v1/organizations/service_accounts/{service_account_id}/workspaces`, the Claude API's Add Workspace To Service Account endpoint, is a mirror of `POST /workspaces/{workspace_id}/service_accounts`. The difference lies in how the request is addressed: this endpoint starts from the service account, whose ID goes in the path, while the workspace ID goes in the body. Both endpoints create the same membership between the service account and the workspace.